Sent is different from processed in a Claude Managed Agents session. A `user.message` or `user.interrupt` can wait behind earlier events before the agent gets to it, and the stream shows which state it is in. An ISO 8601 timestamp records the moment processing finished, while `null` says the event is still in the queue. There are exceptions: three types (`user.define_outcome`, `user.custom_tool_result`, `user.tool_result`) skip the queue, and an interrupt sent during a budget pause is ignored and never shown. The field that carries the `null` or the timestamp is `processed_at`.